How can a team running a Java backend trace its calls to Claude one request at a time? The Anthropic Java SDK (`com.anthropic:anthropic-java`) emits one span per outgoing request, provided the application has registered a tracer provider. Three requests sent to the Claude API therefore yield three spans, which can be forwarded to the observability platform that the team uses. The standard behind this behavior is OpenTelemetry, and the SDK feature is called OpenTelemetry tracing.